**Scripts, scheduled runs, and other requests with no app kind**

Scheduled runs, scripts, and connection tests can reach a Claude Enterprise Inference hooks server with no indication of which kind of app is involved. The gap is not limited to those: a request from any app, even one on a phone, can lack the information. It means only that the app isn't known or fits none of the five kinds (mobile, desktop, web, CLI, IDE). Decide in advance what verdict logic your AI security server applies when `source.client` is absent or `null`.